The `thinking` parameter has two settings that Claude Fable 5.2 and Claude Mythos 5.2 refuse with a 400 error. One disables thinking, and the other is manual extended thinking with a token budget:

```text
thinking: {type: "disabled"}
thinking: {type: "enabled", budget_tokens: N}
```

Both models run adaptive thinking at all times, deciding for themselves when and how much to think, just as Claude Fable 5.1 does. Depth is governed by the effort parameter. All five effort levels work, and `high` is the default, also unchanged from Claude Fable 5.1.